**Q: The citations in a `policy-diff` report have already been checked against primary sources, haven't they?**

A: No, and the report says so. The output template of the `policy-diff` skill, in the regulatory-legal plugin of Anthropic's claude-for-legal repository, ends with a warning that the regulatory citations and policy references were AI-generated and have not been checked against a primary source. It adds that "AI-generated regulatory citations are sometimes fabricated, misquoted, or stale." Before acting on any requirement, the reader is told to confirm the rule's accuracy, effective date and current status against Westlaw, the firm's research platform, or the issuing authority's website. Each citation carries a tag showing its origin, such as `[Federal Register]` or `[web search — verify]`. Those tagged `verify` carry higher fabrication risk and should be checked first.